**Review of a CMEK maintenance runbook for Claude Platform**

A team using customer-managed encryption keys (CMEK) submitted this runbook. With CMEK, the key lives in the team's key management service (KMS), while Claude holds a record pointing to it.

```text
Yearly key maintenance
1. Rotate the key material within the same key in the KMS.
2. Update the key in the Claude Console.
3. Destroy the earlier key material.
4. Archive unused workspaces, then choose Delete encryption key.
```

**Step 1: approved.** Rotation within the same key happens in your KMS, at whatever interval you pick.

**Step 2: remove.** Claude requires no action when key material is rotated within the same key.

**Step 3: blocking.** Earlier key versions should stay enabled after a rotation. Destroying key material belongs with deleting the key and scheduling it for deletion: in each case Anthropic can't recover the data the key protects. Anthropic also can't undo the action, since it keeps no copy of the key. Replace this step with "Confirm that earlier versions are still enabled."

**Step 4: won't work as written.** **Delete encryption key** in the Claude Console removes the key's record, and it is allowed only while no workspace uses the key. Archived workspaces count as users of the key, so archiving doesn't clear the way. Where the action is allowed, it is irreversible. The runbook should also say which object it means, because deleting Claude's record is a different action from deleting the key in the KMS.